An engineering manager learns that her team's Claude Code sessions are sending separate requests to a checking model. She had understood that the server would do this checking, and the team's traffic passes through a company gateway.

In auto mode, Claude Code can ask the server to review actions, which is called server-side classifier review. Sometimes the server doesn't review the session: a response completes with no review results, or the server answers that it doesn't review this session. Claude Code can then fall back to its own classifier requests, and some accounts are billed for those.

Two causes are the most common. One is an LLM gateway or proxy that drops the request for review or the results. The other is a platform, region, or credential without server-side checks yet. She should ask whoever runs the gateway to pass the review request and results through.